The status table for a legal-clause summarizer says round 2 scored lower than round 1. Its maintainer can see the drop in that single row but not what lies behind it, and the results page open in his browser still dates from the baseline.

In the `/claude-api hillclimb` loop, where a Claude app is edited and re-scored round by round, the table has a companion. The HTML report is rebuilt every round alongside the status table so the results can be explored visually, down to individual cases. It adds to the table and does not replace it.

Once the round's runner has exited, he runs the builder on `.claude/hillclimb/<flow>/` with `node` or `bun`: `shared/evals/report/build-report.mjs` if it is on disk, otherwise `shared/evals/report/build-report-lite.mjs`, both relative to the claude-api skill's base directory.